The author of a dependency-audit bot put all her error handling in the code that watches the agent while it works. She expected that a deleted repository would make the agent stumble a few minutes into the job. Instead, her program crashed earlier, on the line that sets the job up.

That is how Claude Managed Agents treats resources, the files, GitHub repositories and memory stores attached to a session. They are resolved during session creation. A GitHub repository that cannot be reached, or a bad `file_id` (the identifier of an uploaded file), surfaces on the session create call itself rather than mid-run.

Her handling for these two problems therefore belongs around the create call, which in the TypeScript SDK is `client.beta.sessions.create`. Catching the failure there lets the bot report the unreachable repository to the user before the agent has done any work.